**`/recap` and relayed requests in Claude Code**

`/recap` is a Claude Code command that, as of version 2.1.284, declines with a short notice depending on how it arrives. It declines when relayed from a chat thread, including the user's own thread, and when it comes from a routine or a webhook. It runs as before when typed in the terminal, the Claude apps, Remote Control, `-p` or an SDK host.